# Troubleshooting Claude Tag settings requests

These entries apply to the Claude Tag API, the beta API through which Claude Enterprise organizations manage Claude's settings in Slack channels and workspaces.

**Check the key before anything else.** Looking up channels and changing their settings require an Enterprise Admin API key. For Python code that calls `anthropic.Anthropic()` with no arguments, that key belongs in `ANTHROPIC_API_KEY`.

**Symptom: the channel list is empty.** You called `client.beta.organization.claude_tag.slack_channels.list` with `slack_workspace_id` and `slack_channel_id`, and `page.data` holds nothing. If your Slack is an Enterprise Grid, repeat the search under the Grid's ID first. When the channel still isn't found, set it up. Setup gives it the `slch_` ID that updates require.

**Symptom: valid settings in a failed request were not saved.** This is expected. One rejected setting causes the API to store none of the settings in that request, for channels and workspaces alike. Correct the rejected one and send the request again.

**Symptom: setting a value to `null` returns `400`.** Sending `null` normally clears a stored setting so that it is inherited again, but two stored values cannot be cleared:

- The reply mode, which sets how Claude takes part in a channel.
- An environment that is a restricted runner pool, meaning a pool that only some members may use and that an organization owner chooses in claude.ai.

Remove that entry from the request. A setting left out keeps its value.

**Symptom: a setting is missing from the update response.** The returned channel lists only what the channel stores. A setting that it inherits from the workspace or the organization's Slack defaults doesn't appear.